Gradient Labs gained two things with Claude that Anthropic's case study listed among its results. One was the flexibility to automate almost 80% of tasks within customer support and operations functions. The other was an AI Agent platform that is safe and compliant to work in regulated banks. Gradient Labs builds its product specifically for financial institutions.